Before showing a Claude model a clock or warning it that its next call is the last, a developer checks how that specific model handles such text near tool results. The reason is that some Claude models take application-written text inside or straight after a tool result for a possible prompt injection. The check applies to every signal, the name for a count that the model can see and pace itself to in a Claude API agent loop.